`hooks`, `mcpServers` and `lspServers` in a Claude Code plugin's `plugin.json` manifest each accept a path to a `.json` file, an inline config object, or an array of either. They load together with `hooks/hooks.json`, `.mcp.json` and `.lsp.json` respectively. Inline MCP and LSP server configs are keyed by name. `mcpServers` also accepts `.mcpb` or `.dxt` bundles, and an MCP server name declared later replaces an earlier one.

```json
{
  "name": "deploy-tools",
  "hooks": "./config/extra-hooks.json",
  "mcpServers": {
    "deploy-api": {
      "command": "node",
      "args": ["${CLAUDE_PLUGIN_ROOT}/server.js"]
    }
  },
  "lspServers": "./.lsp.json"
}
```